**After moving to the Claude Agent SDK, which exception do I catch when my input guardrail rejects a message?**

With a plain-function check there is nothing to catch. In the OpenAI Agents SDK, a blocked message raises `InputGuardrailTripwireTriggered`, imported from `agents.exceptions`, and the caller has to handle it. In a Python port to the Claude Agent SDK, the check is your own function, and you return its rejection text without running the agent.

```python
import re

def has_dollar_amount_check(user_input):
    if re.search(r"\$\d+", user_input):
        return True, None
    return False, "I need a dollar amount to process this. Please include one (e.g., '$47')."

async def run(msg):
    allowed, rejection = has_dollar_amount_check(msg)
    if not allowed:
        return rejection
    ...  # open ClaudeSDKClient here
```

Given "Need approval for the thing", the OpenAI version raises the exception, while this version returns the request for a dollar amount.